**The `chief-of-staff/` breakout**

`chief-of-staff/` is a breakout in Anthropic's Agent SDK workshop (`anthropics/agent-sdk-workshop`). A breakout is an exercise in which you build an agent by combining pre-built tools and sub-agents and writing its prompt. The use case of this one covers meeting prep, email drafting and exec briefings. It is a good pick if you work on workflow automation, productivity or internal tools.